Copying a valid marketplace ID from a different organization's configuration yields `404` in the Claude Enterprise Plugins API, the same status as a correctly prefixed ID that matches nothing. A `400` points elsewhere: for example, a plugin ID such as `plugin_01Hq3vX8kZcN2mB7pR4tY9wL` was supplied where a marketplace was expected. The dividing line is the `marketplace_` prefix on the `marketplace_id` value, and any value that lacks it gets `400`.